Lena built a desktop MCP client that, when a server asks for user input or a model completion, hands back a ticket and lets the server check in repeatedly until the answer is ready. She wonders whether that arrangement carries forward.

It does not under SEP-2663, the Model Context Protocol Tasks Extension proposal created on 2026-04-27. Her design is a client-hosted task, which SEP-1686 permitted for elicitation and sampling, partly to avoid coupling tasks to tool calls. SEP-2260 makes any unsolicited server-to-client request invalid, and each poll a server sends to a client-hosted task would be unsolicited by definition. SEP-2663 therefore removes client-hosted elicitation and sampling tasks. In the extension, the server creates tasks and the client polls. Lena should retire that code path when adopting the extension, confirming details in the current MCP specification and its changelog.